**I run the network side. Our Git instance only accepts traffic from allowlisted IPs. What has to be opened for Claude Security to scan it?**

Use the Outbound IP addresses list for your allowlist. Claude Security, the vulnerability scanner in beta for Claude Enterprise plans, has to reach your repositories to read them. If you use GitHub Enterprise Server or another Git provider, your instance must allow inbound traffic from the addresses on that list. This network step comes on top of granting access: the Claude GitHub App for GitHub Enterprise Server, or an https address plus an auth token for other providers.